**Writes that have to name the bucket's key**

To put an object into a customer's Enterprise Frontier Safeguards (EFS) Amazon S3 bucket, the transcripts and review roles must ask for SSE-KMS (server-side encryption with KMS) and identify the bucket's own key by its full ARN. The verify role, which writes probes under `verify/*` and `safeguards-data/verify/*`, faces no such demand. In the Terraform setup file, the demand appears as two `StringEquals` conditions: `s3:x-amz-server-side-encryption` set to `aws:kms`, and `s3:x-amz-server-side-encryption-aws-kms-key-id` set to `aws_kms_key.retention.arn`.